A board-game publisher ports its rules explainer from Java to C#. The Java version enlarged the output limit whenever an explanation was cut short and then carried on. In C#, the equivalent `SetParams()` call executes, yet the loop ends immediately.

This is how the beta tool runner in the C# SDK for the Claude API works. The runner, which automates tool calls and history, looks at each response's stop reason, the value that says why generation ended. Only `tool_use`, `pause_turn` and `compaction` let it continue. Every other value, `max_tokens` included, ends the loop even when `SetParams()` or `PushMessages()` has just modified state.

State changes therefore belong on turns where `message.StopReason` is `"tool_use"`. On those turns, modifying state also stops the runner from running the tool calls and appending the turn, so the code must push the assistant message and tool result.